**Q: Two engineers, two needs. One has never built with Claude; the other has to ship a fairly standard Claude feature to production. Same reading for both?**

Send them to different resources. The newcomer fits the Claude Courses at https://academy.claude.com/courses, which give step-by-step lessons on building with Claude. The engineer who is shipping fits the Claude use case guides, which are in-depth production guides for building common use cases with Claude; their overview is at https://platform.claude.com/docs/en/about-claude/use-case-guides/overview. The difference is one of purpose. Courses teach in steps how to build with Claude, while the use case guides go deep on common use cases with production as the goal. Your second engineer should check the overview for a guide that matches the feature.